The address operations@ceviche.ai is where a team writes when it wants Claude to be able to answer questions about its bills, approvals and allocations in Ceviche, a finance operations platform for venture funds. Contacting Ceviche is the step that switches the feature on, because activation of Ceviche MCP, the read-only Claude plugin, happens team by team.